Cube, in its Cube Software listing in the Claude marketplace, calls itself "the agentic FP&A platform that helps finance teams shape what happens next." FP&A is short for financial planning and analysis. The description is Cube's own account of its product, and it introduces a listing that connects Claude to a customer's Cube data through the Cube MCP server.